Cumulative Zoom Video SDK usage since the start of the year is built from monthly figures: one `calculateMonthlyUsage(year, month)` request per month from January to now, run together through `Promise.all`. Sessions and participant-minutes (the sum of every participant's session time) are then totaled, priced with the tiered calculator `estimateMonthlyCost`, and returned alongside a per-month breakdown, growth rates and a monthly average. The "Minutes Calculation for Billing" guide in the partner-built Zoom plugin (anthropics/knowledge-work-plugins) names this function `getYTDUsage()`, which returns:

```javascript
return {
  year,
  asOfDate: now.toISOString().split('T')[0],
  ytdTotals: {
    totalSessions: ytdTotals.totalSessions,
    totalParticipantMinutes: Math.round(ytdTotals.totalParticipantMinutes),
    estimatedCost: estimateMonthlyCost(ytdTotals.totalParticipantMinutes)
  },
  monthlyBreakdown,
  growthRates,
  averageMonthlyUsage: Math.round(ytdTotals.totalParticipantMinutes / currentMonth)
};
```